A startup founder will open his app in front of an audience and wants the first few seconds on screen to make an impression. He asks a teammate what to put in the prompt to Claude about motion.

The teammate points to the `<use_animations>` block of `FRONTEND_AESTHETICS_GUIDE.md`, a prompt guide in Anthropic's archived repository `anthropics/riv2025-long-horizon-coding-agent-demo`. It tells Claude to use modern CSS animations, transitions and the Web Animations API to add micro-interactions to the generated UI. The guide calls this "a key aspect of success" and gives its reason: "we want to surprise and delight users when the UI is first revealed."

Animations and micro-interactions are to be used skillfully throughout the app, but one moment gets particular emphasis. The block asks for "a beautifully orchestrated animation when the user first loads the page," which is the moment the founder's audience will see.